**Is an interstitial page mandatory between Claude's connector dialog and Claude's approval page? A colleague says we must build one.**

No, it's optional. In the beta sign-in with Claude flow, when Claude's request reaches your connector's authorization server with `idp_hint=claude`, you're free to send the person directly to Claude's approval page.

If you want people to see your site before that, you can show a Continue with Claude page first. It has a single button, labeled with one of the allowed phrases for Claude sign-in buttons. Put your product's name on that page. The person might have come from a plugin, meaning a bundle of connectors and tools, that someone else published.